A game studio lets Claude query its build-farm MCP server through a tunnel installed with programmatic access. The infrastructure lead wants to replace the tunnel's token with a new one and needs the exact sequence.

In a Docker Compose deployment of MCP tunnels on Claude Platform (research preview), the setup component handles rotation. Working inside `mcp-tunnel/`, she first edits `docker-compose.yaml` and increments `--token-version` in the `setup` service command. Next she exports the Workload Identity Federation identifiers and a freshly minted OIDC JWT, re-runs setup, loads the new token and restarts cloudflared:

```bash
export ANTHROPIC_FEDERATION_RULE_ID=fdrl_...
export ANTHROPIC_ORGANIZATION_ID=00000000-0000-0000-0000-000000000000
export ANTHROPIC_IDENTITY_TOKEN=...

docker compose run --rm setup

export TUNNEL_TOKEN=$(sudo cat data/tunnel-token)
docker compose up -d cloudflared
```

She also exports `TUNNEL_ID` if it was set during install, and `ANTHROPIC_WORKSPACE_ID` if her federation rule is workspace-scoped.